Moving a working C# request over to a beta feature of the Claude API leaves its general structure intact and changes where the call goes and where its types come from. Any feature gated by an `anthropic-beta` header counts as beta. In the Anthropic C# SDK, the import `Anthropic.Models.Messages` is replaced by `Anthropic.Models.Beta.Messages`, and the path `client.Messages` is replaced by `client.Beta.Messages`.

| | Non-beta | Beta |
|---|---|---|
| Call | `client.Messages.Create(...)` | `client.Beta.Messages.Create(...)` |
| Namespace | `Anthropic.Models.Messages` | `Anthropic.Models.Beta.Messages` |